Having registered a Google Cloud Storage bucket from a script, an operations engineer at a podcast-transcription startup hunts through the Admin API for the infrastructure template that builds it. The template comes from the Claude Console.

For customer-owned storage in Enterprise Frontier Safeguards (beta), which keeps a workspace's Sealed Safety Data in your own bucket, the Terraform file is downloaded like this:

1. Open the [Data retention](https://platform.claude.com/data-controls/retention) page and select **Organization** at the top. Confirm that you are in the Anthropic organization that registered the bucket.
2. Next to the registered bucket, click **Finish setup**.
3. Choose **Terraform** and type the Google Cloud project's ID.
4. Save `customer-bucket-setup-gcs.tf` into an empty folder.

This step asks for the project ID, whereas registration took the project number. The dialog also displays the two `terraform` commands with the engineer's own values filled in.